Infrastructure as code can cover most, though not all, federation rules in Claude Platform's Workload Identity Federation (WIF). A script holding an OAuth token may create and change rules whose scope is `workspace:developer` or `workspace:inference`. For a rule with a different scope, such as `org:admin` or `workspace:manage_tunnels`, the work is done in the Claude Console. If the scope is `org:admin`, the chosen target also has to be a service account whose `organization_role` is `admin`. The field that draws this line is the rule's `oauth_scope`.